The field `distinct_connectors_used_count` reports distinct connectors on a user activity record in the Claude Enterprise Analytics API, inside `cowork_metrics` and `chat_cowork_unified_metrics.sessions`. For dates before December 14, 2026, it leaves out most connector use in Cowork cloud sessions, which run in Anthropic-managed environments instead of on the user's machine. One record can therefore show connector calls and zero distinct connectors for the same day. Because those dates are not restated, the count can rise on December 14 with no change in use, so totals from before and after that date should not be compared.